**Q: I think Claude-SearchBot is misbehaving on my company's site. I was about to report it from my personal email account. Is that fine?**

Send it from a work address instead. Anthropic takes questions about its bots (ClaudeBot, Claude-User and Claude-SearchBot) and reports of possible malfunctions by email, and it asks that you write from an email address that includes the domain you are contacting it about. Without that match, reports are difficult for Anthropic to verify.

If the trouble is on your company's website, then, use an address at that same domain. The request applies to general questions about the bots as well as to malfunction reports.